Panther's cloud security monitoring platform uses Claude to power five key security functions listed in Anthropic's case study. They are interactive analysis and correlation of security alerts, automated alert triage at junior/mid-level analyst capability, recommending security rule refinement, detection-as-code feedback loops, and novel pattern detection across enterprise data. Panther accesses Claude through Amazon Bedrock.